**Q: New to this. The Vybit Notifications plugin for Claude keeps mentioning "vybits." Is a vybit just one of the custom sounds?**

No, a vybit is a notification endpoint on the Vybit notification platform. The plugin's description in the Claude marketplace spells this out when it says Claude can "Create and manage notification endpoints (vybits)". Custom sounds come into the picture as a separate part of the description: with the Vybit Notifications plugin, Claude can trigger push notifications with custom sounds. So the word names the endpoint, and the plugin lets Claude create those endpoints, manage them, and trigger push notifications through Vybit.